A print-on-demand merchandise shop decides whether to show its approval modal by reading its own config file to see how each tool was set up. Some calls now hang unanswered, while a few replies get rejected.

With Claude Managed Agents (beta, TypeScript SDK), the event is the right thing to inspect:

```ts
if (
  (event.type === 'agent.tool_use' || event.type === 'agent.mcp_tool_use' || event.type === 'agent.custom_tool_use') &&
  event.evaluated_permission === 'ask'
) {
  // show the modal, then send user.tool_confirmation
}
```

`evaluated_permission` is the outcome for that particular call. It equals `'ask'` for tools under the `always_ask` policy and also for tools under `auto` when the server reached no determination, so one check covers both. It leaves out calls that the server denied under `auto`, which carry `'deny'`. Those need no answer, and a `user.tool_confirmation` sent for one returns a 400. The configured policy alone cannot tell the `auto` outcomes apart.